`files[]`, `marketplace_id`, and `release_notes` are the `multipart/form-data` fields of `POST /v1/organizations/plugins`, which creates a plugin in the Claude Enterprise Plugins API. `files[]` carries either one `.zip` or `.plugin` archive, or one part for each file. The optional `marketplace_id` names an organization-owned `manual` marketplace. Without it, the plugin goes to the organization's library marketplace, which is created on first use. The optional `release_notes` holds up to 5,000 characters, appears in claude.ai's version history, and is returned on the version.